Weak handoff criteria, escalation paths and exception handling tend to show up when the founder steps away, and a startup can look for them before it grows further. One method is to have Claude map the company's workflows and then ask how each would fare during a week-long founder absence. Claude can then help examine where the stalled ones fail and suggest fixes, which tells the founder which Claude Cowork automations to update or replace. This pressure test of scale readiness comes from the Scale-stage chapter of Anthropic's Founder's Playbook.